The eDreams plugin in the Claude marketplace, which finds flights and hotels, works from two details that the user supplies: where they want to travel and when. Its listing states that once it has been told the destination and the timing, eDreams quickly shows the cheapest and best options. The stated aim, in the listing's words, is that "you can decide faster."